**Support reply: "Staging found the new model by itself, production didn't"**

Thanks for sending both configurations. Your two self-hosted Claude Managed Agents servers run the same release, and both have `inference.provider` set to `anthropic`. The difference is that production sets `ANTHROPIC_BASE_URL` to your gateway, while staging calls the Claude API directly.

Staging behaved as expected. Under `anthropic`, as under `bedrock` (Amazon Bedrock), a model newer than the server's release usually needs no configuration, because the server looks it up in the provider's model list. Only `vertex`, `foundry` and `gateway` always need the newer model added to the settings.

On production, saving the agent failed with this message:

```text
model is not supported
```

Under `anthropic` or `bedrock`, that error means the server has not found the model named in the agent. The likely reason in your case is the gateway. A gateway named in `ANTHROPIC_BASE_URL` might forward model calls without serving the model list, which leaves the server nowhere to look up the newer model.

You can use the model without the list. Add a model entry for it, which is a per-model entry in the server's settings, and then restart your production servers. Please include `effort_default` in that entry. If you leave it out, the model can inherit the default effort level of an earlier model.

You also asked about `model_map`. That setting is the step for servers whose `inference.provider` is `gateway`. Your production server uses `anthropic`, so the model entry is the remedy that fits.